JSON Schema 2020-12 is the default schema dialect in the Model Context Protocol (MCP) specification 2026-07-28. A dialect is the version of JSON Schema whose rules a schema follows, and a schema can name one in its `$schema` field. MCP clients and servers MUST support 2020-12 for every schema that leaves `$schema` out. Both sides SHOULD also document which dialects they support. The schema below has no `$schema` field, so it is read as 2020-12:

```json
{
  "type": "object",
  "properties": {
    "name": { "type": "string" },
    "age": { "type": "integer", "minimum": 0 }
  },
  "required": ["name"]
}
```